**Q: Font families available to an MCP App in Claude? I need one for regular text and one for order IDs.**

The host client gives an MCP App two font family tokens among its style variables, which are CSS custom properties. `font-sans` has the value `"Anthropic Sans, sans-serif"`, and `font-mono` has the value `"ui-monospace, monospace"`. Use the first for regular text and the second for your IDs:

```css
.my-app {
  font-family: var(--font-sans);
}

.order-id {
  font-family: var(--font-mono);
}
```

When your app runs inside Claude, the host client provides Anthropic Sans at runtime through style variables. For local development, download and install the fonts from https://brand.anthropic.com/typography.